# Decision guide: where to look for each Claude Code cost question

Claude Code is charged according to the API tokens it consumes, so two developers can have very different costs. Model selection, codebase size and usage patterns, including automation and running several instances, all affect the amount. The right place to look depends on what you want to know.

| Your question | Where to go |
|---|---|
| What does a Pro, Max, Ultra, Team or Enterprise plan cost? | claude.com/pricing |
| I am an API user. How many tokens has this session used? | The Session block of `/usage` |
| I am a subscriber. How is my plan usage going? | The plan usage bars, activity stats and usage breakdown on the `/usage` screen |
| How do we keep a team's spend under control? | Track token usage and set team spend limits |
| How do we bring the cost down? | Context management, model selection, extended thinking settings and preprocessing hooks |

The second and third rows share one screen, which makes them easy to confuse. The Session block displays API token usage and was designed for API users. A person on Pro, Max or Ultra also sees an `Estimated cost` figure there, and it is not their bill.

The last two rows address different needs. An organization that wants visibility and a ceiling needs tracking and spend limits. A developer or team that wants lower costs should work through the four reduction methods, and can use `/usage` to follow token consumption while doing so.